**Q: `AnthropicBedrock()` throws a `ValueError` since I upgraded the Anthropic Python SDK to v1. Doesn't it default to us-east-1?**

That was the `0.x` behaviour, where the client logged a warning and fell back to `us-east-1`. In v1, `AnthropicBedrock` and `AsyncAnthropicBedrock` raise a `ValueError` at construction time when no AWS region can be found. Pass `aws_region=` or set the `AWS_REGION` environment variable:

```python
client = AnthropicBedrock(aws_region="us-east-1")
```

The client resolves the region in this order: the `aws_region=` argument, then the `AWS_REGION` / `AWS_DEFAULT_REGION` environment variables, then the boto3 session configuration for the given `aws_profile`. Earlier releases ignored the profile argument for region lookup.